**Question:** When my code answers Claude's tool search call, I should paste the whole JSON definition of each match (name, description, schema) into the result, right?

**Answer:** Not in the Claude Cookbook's client-side pattern. In the Python recipe "Tool search with embeddings" (November 24, 2025), the handler for a `tool_search` call returns `tool_reference` content blocks instead of full tool definitions. A `tool_reference` block points to a discovered tool by its name and has just two fields:

```python
{"type": "tool_reference", "tool_name": "get_stock_price"}
```

The `type` is always `"tool_reference"`, and `tool_name` is the `name` from the matching tool's definition. The handler returns a list with one such block per tool that the embedding search found, so a search for three tools yields three blocks.